An IT administrator is preparing a finance team's setup and wants to know which remote service Claude will contact when an accountant asks about a blockchain transaction, and what gets called first.

For the `tres-tx-story` skill in the TRES Finance plugin for Claude Code, there is one service. All of the skill's calls use the `TRES Finance MCP` server at this URL:

```
https://ai.tres.finance/mcp
```

The skill's first step, labelled Authenticate, is a call to `get_viewer` with no arguments. Its purpose is to verify the session. Fetching the transaction by its hash is the second step, followed by parsing the data and rendering a flow diagram of the asset movements. The administrator can therefore expect `get_viewer` to come ahead of the transaction query.